**Claude Enterprise seat migration: who runs it**

The Claude Enterprise seat migration is a manual conversion carried out by Anthropic. On the migration date, Anthropic turns every Standard and Premium seat in the Claude Enterprise org into a Claude Enterprise seat. Admins do not need to take any action to trigger it. The transition does come with a disruption: while Anthropic is moving the org to the new consumption model, users may not be able to access Claude.